**Who has to be involved after the operator account is archived?**

*I'd like to fix this quietly tonight: loop over the unlink endpoint, swap accounts, done. Do customers even need to know?*

They do, and the loop won't work. In Linked billing (beta), recovering from an archived operator service account, the account that bills your linked customers, requires each customer to link again. A person with the Admin or Billing role at each customer has to do that, so agree on a time with them before you begin.

The first recovery step is to unlink each linked customer in the Claude Console. The unlink endpoint can't do it, because the endpoint needs the archived account.